**Q: Does Claude Desktop have managed settings for a credential helper script and for capping tokens?**

It has both, and they date back to the baseline configuration listed under Claude Desktop v1.3036.0 (2026-04-16). For the script, `inferenceCredentialHelper` is a string for the helper script, and `inferenceCredentialHelperTtlSec` is an integer for the helper script's TTL (time to live). For the token cap, two integers work as a pair: `inferenceMaxTokensPerWindow` sets the maximum tokens per window, and `inferenceTokenWindowHours` sets the token cap window. All four are MDM keys for plist or registry deployment. Don't confuse the TTL with the helper's timeout, which is a different key, `inferenceCredentialHelperTimeoutSec`, added in v1.8089.0 (2026-05-19).